**Setting it on the server isn't enough for every tab**

Dmitri would like to avoid touching individual laptops at his consultancy. His idea is to put everything in the policy on the Claude apps gateway, the self-hosted service that delivers managed settings by group, and let that govern all Claude Desktop tabs.

That works only partly, because Claude Code reads `parentSettingsBehavior`, the opt-in for settings Claude Desktop passes at startup, only from a session's selected managed settings source. Cowork and Chat sessions don't fetch the gateway policy, so the gateway's block is not their selected source. A Code tab session does fetch it when two things are true: the policy's settings are under `code`, and the conditions for the Code tab hold. The gateway's `code` settings then become that session's selected source.

For Cowork users on laptops with client-side managed settings, Dmitri still deploys `parentSettingsBehavior: "merge"` in the selected client-side source.